**Q: I'm a bit nervous about this one. My understanding is that Infor Industry AI for Claude reads a stale export of our M3 system and then pushes updates by itself. Have I got that right?**

No, its Claude marketplace listing says otherwise on both points. According to the listing, the Infor Industry AI for Claude plugin works on live Infor M3 data, and it keeps "every change behind an explicit yes." As described there, a change waits for that explicit approval before it goes ahead. The statement applies to all the work the listing names for buyers, production planners and customer service reps. The plugin also requires the M3 connector (M3 BE MCP).